**Q: A colleague told me Claude Duet has a second automated check that prompt injection simply can't fool. True?**

The check exists, but Anthropic does not claim it can't be fooled. Claude Duet, Anthropic's proactive agent, runs a separate automated check alongside important actions. It is built on the auto mode classifier from Claude Code and was extended for Claude Duet, and its job is to assess whether the action matches your intent. The check sits outside the model. Even so, Anthropic notes that text hidden in a page can try to sway it, and for that reason treats it as one safeguard among several. Another is the approval card, where you confirm important actions yourself.